**The `workspaceId:` constructor argument**

`workspaceId:` is a named argument accepted by two beta clients of the Anthropic PHP SDK: `Anthropic\Aws\Client` for Claude Platform on AWS, and `Anthropic\GoogleCloud\Client` for Claude Models on Google Cloud (Anthropic managed).

```php
$aws = new Anthropic\Aws\Client(workspaceId: $awsWorkspace);
$gcp = new Anthropic\GoogleCloud\Client(workspaceId: $googleWorkspace);
```

Each client can take the value from an environment variable instead, and the names differ: `ANTHROPIC_AWS_WORKSPACE_ID` goes with the AWS client, `ANTHROPIC_GOOGLE_CLOUD_WORKSPACE_ID` with the Google Cloud client.